**Q: I'm cloning our self-hosted Claude Managed Agents settings file to stand up a separate deployment. Anything in the identity block I shouldn't copy over?**

Yes: the issuer and the signing key, which are configured under `agent_identity`. Workload authorization grants (beta), the signed JWTs that your server exchanges for per-agent OAuth access tokens, require an issuer and signing key that no other deployment uses, so the new deployment needs its own pair. The key is powerful, since anyone who has it can sign as any agent. If it ever leaks, it stays usable until every authorization server has dropped it, which means one authorization server that still accepts the key leaves the exposure open.